An accounts payable supervisor has approval in principle to replace paper invoices with an online form. What she lacks is the preparation: who gets told, who gets taught and who answers questions in the first week.

In Anthropic's Operations plugin, the `/change-request` skill follows an assess-plan-execute-sustain framework, and its Plan stage covers her gap with four items:

- a communication plan: who, what, when and how
- a training plan: what skills are needed and how to deliver them
- a support plan: help desk, champions and FAQs
- a timeline with milestones

Each of her open questions maps to one item. Telling people falls under communication, teaching the form falls under training, and first-week questions fall under support. The timeline sets milestones for the work. She starts by running `/change-request` with a description of the invoice change.